**Claude 3 Haiku compared with Claude Instant 1.2**

Claude 3 Haiku improved on Claude Instant 1.2 in several respects, according to the Claude documentation that the Claude Cookbook guide "Retrieval augmented generation" (July 2, 2024) used as its knowledge base. It had vision capabilities. It was also faster, more performant, more intelligent and more up to date than Claude Instant 1.2. The same guide used Claude 3 Haiku to generate answers in its recorded evaluation run.